A data engineer at a logistics company searches for matching to-dos, gets exactly one hundred back, and knows there are more. He looks for a next-page marker and finds none.

That is how Asana's premium-only task search endpoint, `/workspaces/{workspace_gid}/tasks/search`, behaves. According to the asana-api skill's reference in anthropics/claude-tag-plugins, it has no offset pagination and returns at most 100 results in an unstable order. The reference says to page manually by sorting on `created_at` and adding `created_at.before`. Sorting gives the results a defined order, and the filter then limits each further request to tasks created earlier than those he already has.

```
GET /workspaces/WORKSPACE_GID/tasks/search?text=invoice&sort_by=created_at
GET /workspaces/WORKSPACE_GID/tasks/search?text=invoice&sort_by=created_at&created_at.before=OLDEST_CREATED_AT
```